By default, listing skills through the Anthropic Terraform provider, currently in public beta, fetches every item. To put a ceiling on that count, give the `anthropic_beta_skills` data source a number in its optional `max_items` argument. A value of 0 does not mean zero results: it behaves like an unset argument, and all items are fetched.

```hcl
# Fetches all items, the same as leaving max_items unset
data "anthropic_beta_skills" "everything" {
  max_items = 0
}
```